**Q: What's the field for making an uploaded file expire on Claude's Files API?**

It's `expires_in_seconds`, which is what the Files API uses for file expiration. Spell it exactly that way, in snake case.

Expiration is one part of the Files API. It also handles uploading files, downloading them and referencing them in messages, and it works with a documented set of supported file types, so confirm that your type is in that set before you build around it. The details for all of these, including how to use `expires_in_seconds`, are on the Files API page at `https://platform.claude.com/docs/en/build-with-claude/files.md`.